**Do I have to commit up front to either element-based or pixel-based clicking for my Claude browser agent?**

You don't. With the browser use tool (`browser_toolset_20260801`) on the Claude API, supported models such as `claude-opus-5-6` use both styles and switch according to what the page exposes. Your prompt and what your executor returns steer that choice.

Steer toward element references (tags like `ref_2` from `read_page` or `find`) wherever the page has a usable accessibility tree. They hold up through reflows and layout shifts that make pixel positions fragile, and they let Claude operate controls that are awkward to hit with a pointer. Viewport coordinates are the fallback for content the tree doesn't describe, so your executor should handle both target shapes.